**Error result: the answer for a member you don't run**

An error result, a `tool_result` with `is_error: true` and explanatory text, is the right reply when Claude names a browser use member that your executor lacks or that you disabled. Members are the individual operations of `browser_toolset_20260801` on the Claude API. The block must not be dropped. A Python dispatcher can end with a raise that the calling loop converts into such a result:

```python
raise ValueError(f"Unknown or unimplemented member: {name}")
```

Silently skipping the block would leave a call unanswered, and the API rejects the next request in that case.